**Working back from the setup log to the wrong credential**

Four results in the setup log of a Claude Enterprise MCP tunnel share a fix:

- 401, when a connect token or Developer API key was supplied.
- 403 `Permission denied`, when another API key was stored. A plan or compliance configuration that rules out tunnels gives the same result.
- 404 `Tunnel not found` with a tunnel ID that is correct, when the token belongs to another tunnel.
- `it has no credential`.

In every case, run setup with a new setup token for the tunnel that you're installing.